Check the installed version of the Anthropic PHP SDK before writing new upload code for Claude. At 0.43.0 or above, a project can use the Claude Files API with no beta header, because the API has left beta. Header-free use depends on that minimum version. Once it is met, uploads are made through the client's `files` property, written `$client->files`.

```php
use Anthropic\Core\FileParam;

$file = $client->files->upload(
    file: FileParam::fromString($content, 'name.txt', contentType: 'text/plain'),
);
```